**Q: How can my plugin set an environment variable when Claude Code starts up and have it persist?**

Do it from a SessionStart hook. That event runs when a Claude Code session begins, and it is meant for loading context and setting the environment. Anthropic's hook-development skill, in the plugin-dev toolkit, calls out one special capability of this event: the hook can persist environment variables by appending to the file named in `$CLAUDE_ENV_FILE`.

```bash
echo "export PROJECT_TYPE=nodejs" >> "$CLAUDE_ENV_FILE"
```

That line appends an `export` statement setting `PROJECT_TYPE` to `nodejs`. Keep in mind that `$CLAUDE_ENV_FILE` is for SessionStart only, so it belongs in the script for that event. The skill points to `examples/load-context.sh` as a complete example.